**Code review: reporting bad tool input under Claude's fine-grained tool streaming (Python)**

The change under review handles a Claude API tool that sets `eager_input_streaming`, so its input streams without server-side validation. The variable `raw_input` holds the joined fragments, and `tool_use_id` holds the ID of the call. This code runs after the parse has failed:

```python
result = {
    "type": "tool_result",
    "tool_use_id": tool_use_id,
    "content": '{"INVALID_JSON": "' + raw_input + '"}',
}
```

*What is right.* The author does not try to execute the tool. Input that is malformed or incomplete cannot be run, and the correct move is to report back to Claude. The wrapper is also a good choice. A `tool_result` accepts `content` that is not JSON, yet a single-key object of the form `{"INVALID_JSON": "<the unparseable input you received>"}` leaves no ambiguity about what went wrong and keeps the original text for debugging.

*Problem 1.* The wrapper is glued together from strings. Any quotes or other special characters in `raw_input` go in unescaped. A JSON library should build it.

*Problem 2.* The block lacks `is_error`, which should be `true`.

Requested revision:

```python
import json

result = {
    "type": "tool_result",
    "tool_use_id": tool_use_id,
    "is_error": True,
    "content": json.dumps({"INVALID_JSON": raw_input}),
}
```

Here `json.dumps` handles the escaping and yields the serialized string that goes into `content`.